**Getting a 400 on one plugin marketplace request and a 404 on another, both with organization_id set. What's the difference?**

On the Claude API's Get Plugin Marketplace endpoint (`GET /v1/organizations/plugin_marketplaces/{marketplace_id}`), the two codes point to different problems with the `organization_id` query parameter.

A 400 comes back when the value has the wrong form: it is neither an organization's UUID nor an `org_`-prefixed ID. Fix the string you are sending.

A 404 comes back when the organization named is not a child of the key's parent organization, or when the Plugins API is not available in that organization. The Plugins API is limited to Claude Enterprise organizations and excludes Claude Console organizations and those with HIPAA readiness enabled. A key that is not allowed to read child organizations also gets a 404 for any organization besides its own.